**Looking at just the first two pages of batches from Java**

A quick check of Claude API message batches might need only a page or two, with the program deciding when to ask for more. The Anthropic Java SDK supports that through calls on the page object itself:

```java
BatchListPage page = client.messages().batches().list();
for (MessageBatch batch : page.items()) {
    System.out.println(batch);
}
if (page.hasNextPage()) {
    page = page.nextPage();
    for (MessageBatch batch : page.items()) {
        System.out.println(batch);
    }
}
```

This style is manual pagination, built from `items()`, `hasNextPage()` and `nextPage()`.